On Claude Platform, task budgets have beta status and work with select models only. The feature gives Claude a token count for a whole agentic loop, covering thinking, tool calls, tool results and output, and Claude paces its work against a running countdown. Every Messages API request that sets one needs the beta header `task-budgets-2026-03-13`. In the Python SDK, that value goes in the `betas` list of a `client.beta.messages` call:

```python
import anthropic

client = anthropic.Anthropic()

with client.beta.messages.stream(
    model="claude-opus-5-6",
    max_tokens=128000,
    output_config={"task_budget": {"type": "tokens", "total": 64000}},
    messages=[{"role": "user", "content": "Audit the test suite and list gaps."}],
    betas=["task-budgets-2026-03-13"],
) as stream:
    response = stream.get_final_message()
```